**Briefing: the "What If the Theorist Built This" plugin**

"What If the Theorist Built This" is a plugin in the Claude plugin marketplace on claude.com. Its maker is Lex from SigmaStudioz. The marketplace listing states the plugin's purpose in one sentence: "Find the rule behind a family of results, predict the next case before building, and pick where the rule says success is possible." The listing carries an "Add to Claude" link, which opens in a new tab.

The plugin contains a single component, a skill named `what-if-the-theorist-built-this`. The skill's description gives Claude these instructions:

- Look at a family of related results and find the one rule that lies behind them.
- Use that rule to predict the new case, and do so before anything is built.
- Aim the cheapest test at the rule.
- Give a plain-verdict review when asked.

The first three instructions all center on the rule. The rule is what Claude looks for in the related results, it is what the prediction is drawn from, and it is what the test targets. The fourth instruction carries a condition: the plain-verdict review is given on request.

These statements are how the plugin's marketplace listing describes the plugin and its skill. They set out what the plugin is meant to do and what its one skill directs Claude to do.